# Voice and Tone in the Brand Voice Plugin

Brand Voice is a Tribe AI plugin for Claude Cowork, published in the anthropics/knowledge-work-plugins repository on GitHub. Its brand-voice-enforcement skill includes a reference file, `voice-constant-tone-flexes.md`, that sets out the skill's core mental model: voice is constant, and tone flexes by context.

## Voice

Voice is who the brand is. It covers personality, values and identity, and the file suggests thinking of it as the brand's character. Voice never changes, whatever the channel, audience or content type.

The anchor of voice is a table called "We Are / We Are Not". It defines the brand's personality in paired attributes. One half of each pair names something the brand is, and the other half names the boundary the brand should never cross.

## Tone

Tone is how the brand speaks in a given moment. The file compares it to a person who adjusts their tone when talking to a friend, to a CEO or to a large audience. A brand adapts to context in the same way while its character stays fixed.

The skill adjusts tone along three independent dimensions:

- **Formality** is how formal or casual the language is.
- **Energy** is how much enthusiasm, urgency or dynamism the content conveys.
- **Technical depth** is how much domain expertise or technical detail is included.

A table called the Tone-by-Context Matrix combines the three dimensions for each content type, giving settings for contexts such as cold outreach, enterprise proposals and social media.